**Clever idea: my teammate's default model has no Auto mode, so I'll send them a claude.ai/code/new link with a model that does. That unlocks it for them, yes?**

That won't work. The Claude app for iOS and Android doesn't let a link give anyone access to Auto mode, one of Claude Code's permission modes. When a `https://claude.ai/code/new` link names a model that supports Auto mode and the recipient's default model doesn't, the app ignores the `model` parameter and your teammate stays on their default model.

The `mode` parameter offers no route either. Its values are `plan`, for Plan mode, and `code`, for Accept edits mode in a cloud session or Manual mode in a Remote Control session on their own computer.